# Troubleshooting: a mod Claude wrote in Claude Code isn't working

A mod is a Claude Code plugin with a code file that responds to events. Begin by finding out whether yours loaded: run `/plugin` at the Claude Code prompt and press Tab until you reach the **Installed** tab. A loaded mod is listed there, and the same tab lets you turn it off. Then match your symptom.

**Claude wrote the mod, but it never loaded and no prompt appeared.** Claude Code neither loads the mod nor asks about it in these situations:

- The session is in `dontAsk` permission mode, so nobody can approve it.
- The mod was written by a `claude -p` run in a mode that asks first, and that run has nobody to ask.
- The session is interactive and you haven't accepted the trust prompt for the directory.
- Mods are disabled by `--safe-mode`, `--bare`, `disableAllHooks` or your organization's managed settings.

**A transcript line beginning with the mod's name says the change didn't load.** Ask Claude to fix it, and paste that line into your message so that Claude sees it.

**The mod loads but behaves differently from what you wanted.** Tell Claude what to change.

**The mod is missing from a new session.** This is expected, since a mod Claude wrote loads only in the session that made it.

**The mod's files have disappeared.** Claude Code deletes a session's mods folder (`~/.claude/dev-mods/` plus the session's ID) once the folder is older than `cleanupPeriodDays`. To avoid losing a mod, copy its directory out beforehand to a location you control, such as `~/mods/git-branch`.